**Or sign in with Claude.ai** is the option on Claude Desktop's welcome screen for fleets where the administrator kept the cloud provider keys so that each user can switch to Claude Enterprise. If it doesn't show, `disableDeploymentModeChooser` is still set or `deploymentMode` is `3p`, and nothing migrates. Remove both keys from the policy or profile. Also remove `disableDeploymentModeChooser` from what your bootstrap server returns, if your settings come from one.